**Healthy-looking signals that don't prove a Claude Enterprise MCP tunnel works**

Several indicators around an MCP tunnel can look fine while a problem remains. Each one calls for a specific follow-up. The guidance covers research preview tunnels in claude.ai only on release 3.0.0 or later.

The first is the **Ready** status on the tunnel's page in claude.ai. It does not show whether the tunnel client is connected, so that connection needs a check of its own. The **Needs certificate** status has a definite meaning: while it is displayed, Claude sends the tunnel no requests.

The second is a passing run of `doctor`, the tunnel client's diagnostic command. All of its checks succeed in two failure cases: a tunnel at capacity, and a log that shows `exceeds limit 100`. Look for both when the client stays disconnected despite a clean report.

The third is a Helm pod with the status `Running`. If a new pod is running but not Ready, examine the client's connection and the tunnel's capacity together. Related rollout statuses have their own remedies: `Pending` calls for checking that the cluster has room for the added pod, and a status with no listed fix calls for this command, followed by correcting what it names and applying the change:

```bash
kubectl -n mcp-tunnel describe pod <pod>
```

The fourth is traffic that keeps flowing during a stalled Helm rollout. The old pods stop serving once they restart, which is why the stall should be corrected immediately.

Last, a connected stack doesn't validate the connector itself. When adding it fails or tools are missing, the checks after connectivity are, in order, that the connector's organization lists the tunnel, that a certificate exists, that the subdomain matches a route in each install, and that the URL carries the server's path, such as `/mcp`.